A list of applicable coding standards, ordered by relevance, is what a user of the Qodo plugin for Claude Code receives when about to write, edit, or refactor code. The standards come from Qodo's rules database, and semantic search (search by meaning) picks out the ones that best fit the task at hand. The skill that runs this lookup is called `qodo-get-rules`.